**Design note: rolling out /on-brand with Claude Cowork**

**Goal.** Every Claude output across the organization should stay on-brand. The approach follows Claude Academy's use case "Encode the brand as a skill," listed at roughly 15 minutes, in which a design team has Claude Cowork turn its brand docs into a shared skill, meaning a reusable command, called /on-brand.

**Stage 1: review, then harden.** The team treats Claude's first /on-brand as a starting draft. After a version passes the team's own brand review, the skill owner asks Claude to tighten it with a message such as "Edit the /on-brand skill with my feedback." Four things get added at this stage: the exception list, sub-brand variations, accessibility minimums and the phrasing the team never wants to see.

**Stage 2: make the rules visible.** Claude can publish a brand-compliance summary as an artifact, which lets anyone see exactly what the skill enforces today. The request reads, "Publish a one-page summary of what /on-brand enforces as an artifact for the whole company." When the skill changes, the owner asks again so that the summary shows the latest guidelines.

**Stage 3: share the skill.** The hardened skill carries the tokens, the type scale, the voice rules and the refusal list. Sharing it workspace-wide puts marketing, product, sales and support on the same system whenever they generate content.

**Expected effect on the design team.** With all four groups generating from one set of rules, designers no longer have to police the brand after the work has been produced.